**What does a call to Claude look like in PHP, start to finish?**

*Hi all! I've inherited a PHP codebase and want to add Claude to it. Do I pass one big options array, or is it done some other way? I'll want JSON output too.*

The Claude PHP SDK uses named arguments. Create the client with `new Client()`, then call `$client->messages->create()` with `maxTokens:`, `messages:` and `model:`. Each message is an array with `'role'` and `'content'` keys. For structured outputs, where Claude's reply follows a JSON schema you supply, add `outputConfig:`.

```php
$client = new Client();

$message = $client->messages->create(
    maxTokens: 1024,
    messages: [
        ['role' => 'user', 'content' => 'Extract the order number: order A17 shipped.'],
    ],
    model: 'claude-opus-5-6',
    outputConfig: OutputConfig::with(format: JSONOutputFormat::with(schema: $schema)),
);
```

Here `$schema` is your JSON schema as an associative array, and both output classes come from `Anthropic\Messages`.